# Troubleshooting Claude Code cloud sessions: first-day problems

These entries cover cloud sessions, in which Claude Code works on a repository in a cloud VM instead of on your machine.

**Symptom: claude.ai/code shows "GitHub access is required for Claude Code cloud sessions" and no sign-in button.**
This can happen on Team and Enterprise plans while the GitHub connector is off. Ask an Owner of your Claude organization to enable it under **Organization settings > Connectors**, then reload claude.ai/code. From there, continue to GitHub and approve the authorization request, which is a one-time step.

**Symptom: public repositories clone, but a private one is out of reach after connecting in the browser.**
Check whether the Claude GitHub App is installed on the GitHub account or organization that owns that repository. The installation is per owner, so having it on a personal account does not cover a company organization. Two things to look at: whether you clicked **Skip** when claude.ai/code offered the installation, and whether a GitHub organization owner still has to approve it.

**Symptom: you want to work without connecting GitHub.**
A cloud session requires GitHub for a GitHub repository. The exception is starting from the terminal, where `claude --cloud` can bundle your local repo. Local sessions have no GitHub requirement, and neither do local sessions with Remote Control, the feature for chatting with a local session from claude.ai or the mobile app.

**Symptom: the Manual permission mode is missing.**
Cloud sessions offer three permission modes: Accept edits, Plan, and Auto. Manual is available from claude.ai and the mobile app in a Remote Control session, along with those three. A local terminal session has all modes.